Before marketplace release, a Claude Code slash command should have a clear description, error messages that help, examples, a good first run and complete documentation. It should also avoid hardcoded paths, document its dependencies, make configuration options clear, carry a version number and come with an updated changelog. The first five points are the User Experience category and the last five are the Distribution category of the pre-release checklist found in the marketplace-considerations reference of the command-development skill in Anthropic's plugin-dev plugin.